**Per-thread status: `session.thread_status_running`, `_idle`, `_rescheduled`, `_terminated`**

The four event types beginning with `session.thread_status_` track transitions of individual threads in Claude Managed Agents: `session.thread_status_running`, `session.thread_status_idle`, `session.thread_status_rescheduled` and `session.thread_status_terminated`. The idle variant carries a `stop_reason`. These events appear mostly in multiagent sessions, though not exclusively. When a single-agent session pauses at its session budget, its primary thread emits `session.thread_status_idle` as well, so single-agent clients can encounter that type.